`{"source": "skills-dir"}` is the entry that allows skills-directory plugins in Claude Code's `strictKnownMarketplaces` setting, the marketplace allowlist that administrators write. `skills-dir` isn't a source that anything is fetched from. If `strictKnownMarketplaces` is set without this entry, skills-directory plugins stop loading. The entry has a limit: once any customization type is locked with `strictPluginOnlyCustomization`, those plugins stop loading whether the entry is present or absent.